Claude Haiku 5.5 was also measured on agent tasks through Claude Managed Agents. On a task set of 79 tasks, with effort (the setting that trades cost for intelligence) at `medium`, it passed 93% of attempts. Each passed attempt cost about $0.011 USD. Anthropic obtained these figures from a single run, so confirm cost per completed task on your own traffic before relying on them.